**`MediaRecorder.start(timeslice)` and Zoom Scribe chunks**

`MediaRecorder.start(timeslice)` should not be assumed to produce later chunks that can always be transcribed independently, according to the Scribe runbook in the partner-built Zoom plugin for Claude. For browser microphone capture sent to Zoom Scribe, the runbook says to rotate the recorder per chunk, restarting it each time, so that every uploaded blob is a standalone file. Its decision tree lists the matching symptom: chunk 1 works but chunk 2 onward is empty, which it attributes to a recorder/container boundary issue.